Custom tools, meaning tools that your own code runs, can be served from a self-hosted sandbox worker in Claude Managed Agents (beta) in two ways. The first is to implement a tool yourself, such as `get_order_status`, and register it with the worker. The second is to wrap an MCP server that lives inside your network: the worker becomes the MCP client, and the server's tools are declared on the agent as custom tools. With the second approach you do not have to run an MCP tunnel.